Running code through Claude Haiku 5.5 on the Claude API depends on declaring a recent enough version of the code execution tool. When checking a project before migration, look at the version string that its requests use:

```text
code_execution_20250522   Python-only, must be replaced
code_execution_20250825   accepted by Claude Haiku 5.5
```

Versions released after the second one are accepted as well. A project still on the Python-only tool has to change, and the oldest version it can choose for Claude Haiku 5.5 is `code_execution_20250825`.